**The anatomy of a Claude Code plugin marketplace**

A plugin marketplace in Claude Code is a catalog defined by `marketplace.json`, saved at `.claude-plugin/marketplace.json` in the marketplace's directory. Three top-level keys are mandatory: `name`, a string; `owner`, an object describing the maintainer; and `plugins`, an array of entries. Inside `owner`, only `name` is required, while `email` and `url` are optional.

```json
{
  "name": "acme-tools",
  "owner": { "name": "Acme Platform Team" },
  "description": "Internal plugins for Acme engineers",
  "version": "1.0.0",
  "plugins": [
    { "name": "formatter", "source": "./plugins/formatter" }
  ]
}
```

The marketplace name is what users type after `@` in a plugin id, here `formatter@acme-tools`. It is limited to letters, digits, `.`, `_`, and `-`, begins with a letter or digit, contains no `..`, and cannot be a reserved name such as `builtin`. Claude Code can't install plugins from a marketplace whose name breaks the character rules, so `claude plugin validate` fails it.

The remaining top-level keys are optional. `description` is shown to users, and validation warns when it is absent. `version` is the marketplace manifest version. Both can instead live at `metadata.description` and `metadata.version`. `metadata.pluginRoot` names the directory that bare plugin source names resolve under, and `$schema` is a JSON Schema URL that serves editor autocomplete and is ignored at load time.

Every entry in `plugins` needs `name` and `source`, a string or object that says where to fetch the plugin. Apart from the directory listing fields, an entry also accepts each field of `plugin.json`, the plugin's own manifest, including `description`, `version`, `author`, `commands`, and `hooks`. Entries are validated separately, so a single invalid one leaves the marketplace itself intact.